A command-line chat tool often needs both live output and a complete message object at the end. The Anthropic Python SDK does the accumulation itself and adds SDK-specific events when the request goes through a context manager, `client.messages.stream(...)`. With `AsyncAnthropic`, the tool enters it using `async with`, prints from `stream.text_stream`, then awaits `stream.get_final_message()`.

```python
import asyncio
from anthropic import AsyncAnthropic

client = AsyncAnthropic()


async def main() -> None:
    async with client.messages.stream(
        model="claude-opus-5-6",
        max_tokens=1024,
        messages=[{"role": "user", "content": "Tell a short joke."}],
    ) as stream:
        async for text in stream.text_stream:
            print(text, end="", flush=True)
        print()

        message = await stream.get_final_message()
        print(message.to_json())


asyncio.run(main())
```